**Return everything the vector store finds and let Claude sort it out?**

*More context seems safer. My custom tool currently converts every match into a `search_result` block for the Claude API.*

Trim it. A tool that supplies search results should return only the most relevant ones, because dumping every match risks context overflow. Rank or filter in your tool handler before building the `search_result` blocks. While you're in that handler, cover the failure path as well: when a search fails, the tool should return an appropriate message. A plain text block that describes the outcome works, for example `{"type": "text", "text": "No results found."}`. Send that block on its own, since a tool result can't mix text blocks with search results.